How would you check whether a hijacked admin or owner session was used to alter your trusted IP ranges from outside? That risk exists when the IP allowlist (beta) settings page is open to admins (Claude Console) or owners (claude.ai) from any IP address. Auditing the list's changes is the way to look. An organization that has set up the Compliance API finds them recorded in its Activity Feed.